# Three Claude for M365 stores compared: credentials and crash records

An administrator looking through Claude for M365 data on a device will find named stores with different jobs. Two contain credentials, and a third tracks tool calls in progress.

**Local storage** carries the signed-in user's identity, meaning the credential sent to the configured model endpoint. Microsoft's sign-in library also keeps Entra ID tokens for the add-in there, for instance the token with which Claude for Outlook calls Microsoft Graph.

**`claude-mcp-gateways`** carries connector tokens. For each connector that the deployment configures and the user has authorized, it has an access token, and a refresh token when the connector issues one.

**`claude-office-inflight`** carries crash-detection records, one for each pane that is running a tool call. A record usually disappears when its call ends. If a Claude for M365 add-in on the same store opens and finds one whose call started over 10 minutes before, the usual explanation is that Office or the add-in closed mid-call. The add-in then reports the record in two ways, as a usage event and as a count in a metric, and deletes it.

On top of the fields that all events or metrics carry, both reports include:

- the Office app that ran the call
- the tool's name or its fixed label
- whether an extra protection for the scripts Claude runs was on for the pane
- whether the finding build is the starting build (yes, no, or unknown)
- the time until the record was found, as a range

Only the usage event includes the app's version, the pane and conversation IDs, and the exact elapsed time. The document's path is left out of both. The common fields describe the reporting pane, which may belong to a different Office app than the one that ran the call.